Archive and delete requests made with the session's organization's key largely fall outside the `limited` cloud sandbox errors in Claude Managed Agents (beta). Unaffected calls include archiving agents, sessions, environments or deployments, deleting sessions or environments, reading or deleting session resources, and archiving or deleting vaults or vault credentials. One warning applies to the last group: do not remove a vault or credential from the sandbox in order to replace it, because creating the replacement there can fail with any key.